**Q: What happens to Zoom webhook events if the service that processes them goes down? I'm following the Zoom plugin's distributed meeting architecture.**

They wait in the queue. The fallback matrix in the Zoom plugin's reference "Distributed Meeting Creation and Event Processing with Fallbacks" (anthropics/knowledge-work-plugins) gives "Buffer in queue" as the primary response when the webhook processor is down. Its fallback is a dead letter queue (DLQ) plus a replay job. A DLQ is a separate queue for failed messages, which the reference also recommends for poison messages, and a replay job moves those messages back for another attempt. This fits the design's backpressure principle of queueing all webhook events and meeting commands, and its topology includes a Dead Letter Reprocessor among the recovery services.